**What to ask Claude Cowork for when comparing against rivals**

To learn your clear wins, your exposed spots and the competitor releases from last quarter that you have not answered, three sentences to Claude Cowork are enough. The first identifies the competitors, for example Acme and Northwind, and asks for a teardown "against us." The second tells Claude to browse their "product, docs, changelog, pricing page, and recent reviews" and produce a feature and positioning matrix. The third requests those three findings. That structure makes up the sample competitive teardown prompt.